**One project, three places, three Claude credentials**

A developer tests Claude API calls on a laptop, runs them again in a CI pipeline, and also uses a tool that asks for a key. Each place points to its own credential. The laptop calls for signing in with the CLI. The pipeline, like a server with an identity provider, calls for Workload Identity Federation. The tool, where neither method works, gets a Developer API key.